"Our CI system proves who it is with a signed token, but who does Claude think is calling?" A developer at a parking-garage payments company asks this while moving a release job away from stored keys.

The answer is set by a federation rule in Workload Identity Federation (WIF) on Claude Platform. A rule, whose ID begins with `fdrl_`, joins two other resources. On one side is a federation issuer (`fdis_...`), the OIDC identity provider registered with the organization. On the other is a service account (`svac_...`), the non-human identity that a federated token acts as.

A JWT must come from the rule's issuer and satisfy the rule's `match` conditions before it can mint a token. The minted token then acts as whatever the rule names as its `target`. Rules are created through the Admin API with an `org:admin` OAuth token, using `client.organization.federation.rules.create(...)` in the Python SDK.